**I'm new to this. We have a fairly modern app that we update all the time. How do we get Claude oriented in it?**

Have Claude draft a map of the repo. For modern apps that a team changes often, Anthropic's article "The path to an AI-native SDLC" (software development lifecycle) recommends asking Claude to read the repository and write the first version. The repo owner then corrects the draft and merges it so that later steps can use it. Four things belong in the map:

- the main areas of the code
- how each area is built and tested
- the conventions the team follows
- the problems new engineers commonly run into